Tomás closed his terminal at the end of the day while Claude Code was re-running a check on his pull request every 20 minutes. The next morning he wonders whether the recurring check is gone, and whether he can count on it overnight.

Tasks created with `/loop` in Claude Code are session-scoped, meaning they belong to the session that created them and need that session open to run. When Tomás resumes with `--resume` or `--continue`, Claude Code restores the tasks that haven't expired, although some tasks are exceptions and are not restored.

For a check that keeps going independently of any session, `/loop` is the wrong tool. Tomás has three alternatives: create a cloud scheduled task, set up a Desktop scheduled task, or use GitHub Actions.